**Q: I created `.claude/settings.json` in our project, so the whole team should have my Claude Code hooks now, right? My teammate says nothing changed.**

Not until you commit it. The shared project file, `.claude/settings.json` inside the project folder, affects everyone working in the folder that contains it, but an uncommitted copy is just a file on your disk and nobody else has it. It reaches a teammate's clone, and a Claude Code cloud session, only after you commit it to version control.

You did choose the right file: it is intended for team permissions, hooks, plugins and the environment variables the project needs. Be aware that some committed settings wait until each teammate trusts the folder, and a few keys never take effect from a repository file.